Three fields describe version state on a plugin object from the Claude Enterprise Plugins API: `served_version_id`, `latest_version_id` and `served_version_pinned`. The first two hold `pluginver_` IDs in the list response.

```json
{
  "served_version_id": "pluginver_01Km7tL4pR9xF5sU2zV3jP6q",
  "served_version_pinned": true,
  "latest_version_id": "pluginver_01Jd5sK2nQ8wE4rT6yU1iO3p"
}
```

This excerpt shows a plugin pinned to an earlier version. The newer version named in `latest_version_id` is stored, but it is not the one being served to members.